Data retention is one of the terms attached to Claude API message threads, the feature that lets every call after a conversation's first send only its new messages. Whether those retention terms are acceptable is the developer's decision, and it comes before adopting a thread as a way to reduce latency. The terms are set out in Anthropic's Message Threads documentation. Anyone proposing a thread for someone else's application should link that retention material next to the proposal so that the owner can decide.